Before merging a small change to `values.yaml`, a reviewer at a water taxi company pauses. The change lets the tunnel reach a new weather tool, and the list it edits was empty until now.

The company runs an MCP tunnel for Claude Enterprise with the Helm chart, and the chart's egress policy is on. The tunnel's proxy logged `upstream connection failed` for the weather tool, a Model Context Protocol (MCP) server; `DNS lookup failed` has the same checks. With the policy on, such a server also needs an entry in the top-level value `networkPolicy.egress.mcpServers`.

The reviewer's caution is justified. The first entry ends the default rule that allows all pods in the release's namespace. She asks for the company's other MCP servers to be added in the same edit, and then the team applies the change. Research preview tunnels need release 3.0.0 or later.